**Paying less for a rulebook sent again and again**

A board-game companion app answers rules questions, and every request includes the same 100,000-token rulebook. On Claude Sonnet 5 (`claude-sonnet-5`), at $2 per million input tokens, that repeated text costs $0.20 each time.

Prompt caching fits this pattern, with separate prices for writing content to the cache and reading it back. On Claude Sonnet 5 the rates are:

| Operation | Price per million tokens |
| :-- | :-- |
| 5-minute cache write | $2.50 |
| 1-hour cache write | $4 |
| Cache read | $0.20 |

Writing the rulebook costs $0.25 with the 5-minute option or $0.40 with the 1-hour option. Each read of it costs $0.02, because a cache read on Claude Sonnet 5 is 10% of the model's base input price. Both writes cost more than plain input, so the savings come from the reads. The 10% figure is not universal: the price of a cache read differs by model.